**How do I know my MCP tunnel really works from a Claude Managed Agents session? Also, what's the vault checkbox about?**

The checkbox comes first. In the Claude Console's Create session dialog box, look under **Credential vaults** and remove every vault the session doesn't need. If any vault stays, select the checkbox confirming that you are authorized to use it. Click **Create session**, and the Console saves the agent and opens the session.

For the test, ask the agent to use one of the tunneled MCP server's tools. A working connection shows a tool call followed by its result. MCP tunnels, which route traffic to MCP servers in your private network, are in research preview on Claude Platform.